A new engineer asked to set up Claude in Microsoft Foundry can run through a short readiness check. Is the Azure subscription active? Can the engineer access the Foundry portal at https://ai.azure.com/? Does the engineer hold a suitable role for the Foundry resource being created? The last question concerns Azure role-based access control (RBAC), and either of two example roles answers it: **Cognitive Services User** or **Foundry User**.